Having two credential sources configured at the same time makes Claude Code complain at startup, which can happen while connecting it to an organization's LLM gateway. To resolve it, decide which credential you intend to use and carry out the step that the message gives for that credential. Earlier versions print `Auth conflict: Both a token (SOURCE) and an API key (SOURCE) are set`. Newer ones show a warning that names the two sources and closes with `auth may not work as expected`.